A new hire at a small ad studio opens the model list and finds several similarly named video options with different version numbers. He asks which generation to use for a fresh campaign. The QuickDesign skill for @quickdesign/cli explains that `kling-2.6-pro`, `kling-2.1-pro` and `kling-2.1-standard` are older versions of Kling, retained for users who have prior workflows built on them. For new work, the skill says to default to the `kling-3-*` models, such as `kling-3-pro` (Kling 3 Pro) and `kling-3-standard`. Since his campaign starts from scratch, a Kling 3 model is the choice; a colleague with an existing Kling 2.1 workflow can still use that version. To compare the Kling models, he lists video costs and filters for Kling:

```bash
quickdesign cost --category video | grep kling
```